On Monday morning a help desk technician, Priya, pushed a new proxy setting to a design studio's computers through MDM (mobile device management). By noon, designers who had left Claude open over the weekend were still going out through the old route, while those who had just started the app were fine.

This is expected in Claude Desktop on 3P. The managed keys that pin a proxy, `egressProxyUrl` (one proxy address) and `egressProxyPacUrl` (a proxy auto-configuration script), are read once at launch. An app that is already running does not pick up a newly added key.

Priya's fix is to have each designer quit Claude Desktop and reopen it after the configuration arrives. If a device still follows its OS proxy settings after that, she checks the version, because releases before 1.44121.1 ignore both keys.